**Troubleshooting: turns fail after putting a model gateway behind self-hosted Claude Managed Agents**

A model gateway is a service that you run to receive the server's model calls. Several failures trace back to how it treats requests and replies.

**Long replies fail.** Check whether the gateway holds streamed replies back. It needs to relay them as they arrive.

**Some turns fail.** Count the `cache_control` breakpoints that the gateway inserts. The allowance is zero when the server keeps the default `anthropic` provider and one when `inference.provider` is `gateway`. Anything above that can break some turns.

**Turns began failing after you set `inference.thinking_binding` to `true`.** With `inference.gateway.format: anthropic-messages`, that setting keeps a model's earlier thinking, but it depends on the gateway forwarding `anthropic-beta` and `thinking.block_binding`. Confirm that both get through before you enable it.

**Earlier thinking isn't kept.** In Claude API requests, the gateway must forward the `anthropic-beta` header whole, together with the `thinking.block_binding` request field. Those two are what let models retain earlier thinking.

**The gateway receives the wrong credential under the default provider.** If you set `ANTHROPIC_AUTH_TOKEN` but left `ANTHROPIC_API_KEY` in place, the server sends the key instead. Remove the key from `.env` on Docker Compose, or from the `cma-server-upstream` Secret on Kubernetes. That Secret is named differently if your server values file has `earlierNames: true`.

**Values in `.env` seem to be ignored on Docker Compose.** Shell values take priority over `.env`. Keep the gateway variables in `.env`, and start each `docker compose` command with `env -u ANTHROPIC_BASE_URL -u ANTHROPIC_API_KEY -u ANTHROPIC_AUTH_TOKEN`.